**Sizing question for self-hosted Claude Managed Agents: how many Git operations run in parallel, and how big can a push be?**

By default, one server carries up to `32` Git requests at once, and a single push can send up to `2147483648` bytes (2 GiB).

The concurrency cap is `git.max_concurrent_transfers` (`CMA_GIT__MAX_CONCURRENT_TRANSFERS`). It applies to each server, and the lowest accepted value is `1`. The push cap is `git.max_push_bytes` (`CMA_GIT__MAX_PUSH_BYTES`), expressed in bytes, with a minimum of `1048576`. Both settings belong in the server's YAML settings file, and a change there needs a server restart.